**Can I tell which Claude model a chat used from the Compliance API's chat list? I'd like to group chats by model and make that column required in my database.**

Each chat returned by `GET /v1/compliance/apps/chats` has a `model` field that names the model selected for that chat, for example `claude-opus-5`:

```json
"model": "claude-opus-5"
```

Grouping by that value works, but a required column would cause trouble. The field's type is string or null, and it may be null for legacy chats that never had a model recorded. Make the column nullable, and give your grouping a bucket for chats with no recorded model.